Marek writes kiosk software for a chain of bank branches and wants customers to talk to remote advisers by video. His first question is what the program has to do at startup, before any call begins, and how it will hear about events later.

In the Zoom Video SDK for Windows, everything starts from one object. `CreateZoomVideoSDKObj()` returns an `IZoomVideoSDK*`, which is a singleton and the SDK's entry point. According to the Windows API reference in the Zoom plugin for Claude, its `initialize(params)` method initializes the SDK, is called once, and returns `ZoomVideoSDKErrors`. Its `addListener(delegate)` method registers event callbacks and returns `void`.

```cpp
IZoomVideoSDK* sdk = CreateZoomVideoSDKObj();
ZoomVideoSDKErrors err = sdk->initialize(params);
sdk->addListener(delegate);
```

Because initialization happens once, Marek puts it in the kiosk's startup code rather than repeating it for each customer's call.